**Agent names as plain lines, or agents as a YAML list**

Two different YAML-related outputs are available for a Claude API list in the `ant` CLI. A parser-ready result, with all items in one YAML list, comes from `--format yaml`, which treats a stream's events the same way. Plain lines of text come from combining it with `--raw-output` and a `--transform` GJSON path that selects strings.

```bash
ant beta:agents list --format yaml
ant beta:agents list --transform name --format yaml --raw-output
```

The second command prints each name of an agent (a beta resource) on a plain line.